Someone who wants a structured path through Claude Code, from the basics to customization, can find one on Claude Academy. That path has four stages. It opens with a part titled "What is Claude Code?", continues with "Your first prompt", then reaches "Daily workflows", and closes its lessons with "Customizing Claude Code". The course built from these four parts is called Claude Code 101.